Whether a group's name and members are set in Claude or in the identity provider depends on how the group was made. Under centralized management (Enterprise plans, beta), a SCIM badge marks a directory-synced group, whose name and membership the identity provider supplies. One built by hand with "Add group" can be renamed, with members added or removed by name or email. Deletion happens through the actions menu. Both kinds appear with member counts, a source filter, and name search on the Groups tab at admin.claude.com.